Who receives a user message in Claude Managed Agents, the agent or the session? It is the session. The agent's ID is used when a session is created from it, and after that, messages are addressed to the session. In Anthropic's Java SDK this shows in both the method path and its arguments: the beta call goes through `sessions().events()`, and the ID that it takes first is `session.id()`.

```java
var params = EventSendParams.builder()
    .addEvent(BetaManagedAgentsUserMessageEventParams.builder()
        .addTextContent("Review the auth module")
        .build())
    .build();
client.beta().sessions().events().send(session.id(), params);
```

Open the session's event stream first, as it delivers only later events.